A sales-operations agent on Claude Fable 5.1 has a long catalogue of CRM actions, most of which a given conversation never touches. The team keeps rewording those rarely used actions and wants to know whether each rewording must invalidate reasoning in chats already running.

It depends on how the tool is declared and whether it has been referenced. Preserved thinking on the Claude API runs a prefix check that verifies the context before each replayed `thinking` block is unchanged, comparing tools by name, description and `input_schema`. A tool marked `defer_loading: true` sits outside that comparison until something references it. An unreferenced deferred action therefore does not count toward the check, whereas rewording a plain tool invalidates all earlier thinking as `tool_schema_changed`.

The exemption ends at the first reference. From that point the deferred tool is part of the comparison, so its text should stay frozen for the rest of that conversation.